`Participant` is the interface describing a user in the Zoom Video SDK for Web. It has a numeric, unique `userId`, a `displayName` string, and an `audio` field for the audio type whose value is `''`, `'computer'` or `'phone'`. Five booleans report state: `bVideoOn`, `muted`, `sharerOn`, `bShareAudioOn` and `isHost`. The Zoom plugin's reference defines it this way:

```typescript
interface Participant {
  userId: number;           // Unique user ID
  displayName: string;      // Display name
  bVideoOn: boolean;        // Is video on
  muted: boolean;           // Is audio muted
  audio: '' | 'computer' | 'phone';  // Audio type
  sharerOn: boolean;        // Is sharing screen
  bShareAudioOn: boolean;   // Is sharing audio
  isHost: boolean;          // Is host
}
```